**Questions and answers about using Enrichley in Claude**

*What is needed before starting?*
The Enrichley plugin, which handles B2B (business-to-business) leads inside Claude, needs an Enrichley account with an active subscription. The user signs in through OAuth, so the API key stays private.

*What is free?*
Quotes are free, and so are previews that fall within the free allowance.

*When does spending need approval?*
Before any paid search or enrichment run, the user looks over the quantity and the maximum credits and confirms. All of this is done in plain language.

*Is there a charge that skips the quote?*
Yes. Email Validation, the feature that checks existing addresses, can be used alone, and validating a single email this way costs 1 credit per check with no separate quote or confirmation. Enrichley says that it also checks catch-alls that other tools leave "catch-all".

*Which tools cover the account, jobs and results?*
For the account there are `enrichley_get_account_status` and `enrichley_get_business_context`. For jobs there are `enrichley_list_jobs`, `enrichley_get_job_status` and `enrichley_get_job_metadata`. The reference tools are `enrichley_get_result_schema`, `enrichley_get_usage_guide` and `enrichley_get_download_instructions`. Finished prospect lists are downloaded from Enrichley.

*How does a person ask about their own data?*
Requests to learn whether Enrichley holds data, to delete it or to opt out go to privacy@enrichley.com or https://enrichley.com/data-removal. Enrichley states that CCPA/CPRA sale or sharing opt-outs are available and that, where it acts as controller, processing relies on legitimate interests under GDPR Art. 6(1)(f).